**The Organization skills tab**

Organization skills is a tab of Plugins & skills in the Organization settings of a Claude Team or Enterprise organization. It holds skills that the organization uploaded and that haven't yet moved into the Inventory tab, the table of the organization's plugins and skills. The tab is conditional: it appears only while the organization has some of these skills.